Two `limit` headers, one for input and one for output, come back when a Claude Messages API request uses `service_tier="auto"` with a model covered by a commitment:

```text
anthropic-priority-input-tokens-limit: 10000
anthropic-priority-output-tokens-limit: 10000
```

The values here are sample values. The headers come as a pair because the capacity is committed in two parts: so many input tokens per minute and so many output tokens per minute. That capacity is Priority Tier, from the legacy service tiers feature, and Anthropic has stopped selling commitments for it.